A Ruby app for a hair salon lets Claude cancel bookings, and the front desk can refuse a cancellation. The developer set a cap on turns, yet after repeated refusals the loop ran past it. The app uses the tool runner in the Claude API's Ruby SDK (beta), which calls the API, runs tool functions and feeds results back.

Refusals are implemented as a take-over, where the code supplies the assistant message and a `tool_result` for every call itself. In Ruby this call goes inside `each_message`:

```ruby
runner.feed_messages(
  { role: "assistant", content: message.content },
  { role: "user", content: tool_results }
)
```

The call does stop the cancellation function from running. The overrun has a separate cause: `max_iterations`, the setting that bounds the runner's loop, doesn't count taken-over turns. The developer needs a counter of their own for those turns and must enforce the limit with it.